**Design note: sourcing and annotating examples for a Claude meal-plan prompt**

**Context.** The prompt asks Claude to write meal plans for athletes. It will include sample input/output pairs, and this note records where they come from, which ones are kept, and how they are annotated.

**Where the examples come from.** They are drawn from prompt evaluations, which score the prompt's responses. In the evaluation's HTML report, we look for a response that scored well. The target is a 10, and the fallback is the highest score in the report. The input and the output are both copied into the prompt.

**Which ones are kept.** The set has to be representative of the most important use cases, so the common kinds of athlete request come first. It also has to include corner cases, the unusual inputs that might trip up the model.

**How they are annotated.** A brief explanation follows each example, positioned after the closing `</ideal_output>` tag:

```
<ideal_output>
[Your example output here]
</ideal_output>

This example meal plan is well-structured, provides detailed information on food choices and quantities, and aligns with the athlete's goals and restrictions.
```

**Rationale.** The sample plan tells Claude what to produce. The added sentence supplies the reason the plan is considered ideal by naming its structure, its detail on foods and quantities, and its fit with the athlete's goals and restrictions. Examples become more effective when they carry an explanation like this one.